To avoid paying for repeated history, the developer of an interactive-fiction game on the Claude API plans to send only the player's newest line and let the server remember the story so far. He assumes some setting makes this possible.

The feature he is thinking of is prompt caching, and it works differently. With caching enabled, each turn still resends the conversation in full: system prompt, tool definitions and every prior turn. Only the price changes. Whatever is already cached is billed at the model's cache-read rate instead of the base input rate.

So his game keeps building complete requests, and the saving appears on the bill, not in request size. The cache-read rate is a small fraction of base input and differs by model. Switching models mid-story loses the benefit for the accumulated history, because caches are per-model.